"Literary and Rhetorical Analysis" is the name Anthropic's `k12-lesson-plan-creation` skill gives to its grades 6–8 English language arts band. The typical arc, scaled to the teacher's request, is Launch → Close Reading → Structured Discussion → Vocabulary & Craft → Writing Task → Formative Check. The Launch poses a compelling question, and students answer it in a brief quick-write that they do not share. The Formative Check returns to that quick-write and asks how their thinking has changed and what evidence they would cite now.